**Linking a Google Cloud project when the ZDR terms don't appear**

A project may have to be linked first when a company on Claude Models on Google Cloud (Google managed) can't see the Platform Zero Data Retention terms in the Verification Portal. The choice of project is a question for the Anthropic account team, which is also the contact whenever the terms fail to appear on any platform. The link that might be needed in the Google managed case is the one for **Customer use**.